A student building a recipe app sends a request with a pantry lookup attached and gets back no finished answer, only a block naming her function and some input. Nothing is broken. A Claude API response with `stop_reason: "tool_use"` is the signal for her code to run the requested tool and return the output as a tool result, which is a user message holding a `tool_result` block tied to the call's id. In TypeScript, where `runTool` is her function that executes a tool by name:

```typescript
if (response.stop_reason === "tool_use") {
  messages.push({ role: "assistant", content: response.content });

  const toolResults = response.content
    .filter((block) => block.type === "tool_use")
    .map((block) => ({
      type: "tool_result",
      tool_use_id: block.id,
      content: runTool(block.name, block.input),
    }));

  messages.push({ role: "user", content: toolResults });
}
```

She then sends `messages` again, repeating until the stop reason is something else, which marks the final answer.